**If our user profiles live in a Claude API organization, does my Amazon Bedrock app have to start authenticating with that organization's credentials?**

No. Two sets of credentials do two separate jobs. On Amazon Bedrock, Claude Models on Google Cloud (Google managed), and Microsoft Foundry, you create user profiles, which attribute requests to end customers, in an Anthropic organization on another platform. Usually that platform is the Claude API. The credentials of that organization serve only to manage the user profiles.

Requests to Claude keep using your cloud platform's credentials. In your case, the code that creates or manages profiles authenticates to the Anthropic organization, while the code that calls Claude on Amazon Bedrock authenticates just as it does today.